**Q: I assume the label-formatting helper in the Data Analyst plugin's data-visualization skill turns 0.125 into "12.5%" in percent mode. Correct?**

No. In `format_number`, from Anthropic's anthropics/knowledge-work-plugins repository, `'percent'` only returns `f'{val:.1f}%'` and does not multiply by 100, so you would pass 12.5. The default `'number'` type abbreviates to one decimal with B (absolute value ≥ 1e9), M (≥ 1e6) or K (≥ 1e3), and prints smaller values as whole numbers. The `'currency'` type does the same with a `$` prefix, so 2,500,000 becomes `$2.5M`. Any other type returns `str(val)`.

```python
def format_number(val, format_type='number'):
    """Format numbers for chart labels."""
    if format_type == 'currency':
        if abs(val) >= 1e9:
            return f'${val/1e9:.1f}B'
        elif abs(val) >= 1e6:
            return f'${val/1e6:.1f}M'
        elif abs(val) >= 1e3:
            return f'${val/1e3:.1f}K'
        else:
            return f'${val:,.0f}'
    elif format_type == 'percent':
        return f'{val:.1f}%'
    elif format_type == 'number':
        if abs(val) >= 1e9:
            return f'{val/1e9:.1f}B'
        elif abs(val) >= 1e6:
            return f'{val/1e6:.1f}M'
        elif abs(val) >= 1e3:
            return f'{val/1e3:.1f}K'
        else:
            return f'{val:,.0f}'
    return str(val)
```